Whether Google or Anthropic manages a deployment of Claude Models on Google Cloud makes no difference here: both forms are listed as stable. So are Microsoft Foundry, the Claude API itself, Claude Platform on AWS, and Amazon Bedrock along with Amazon Bedrock (bedrock-runtime). The capability that Anthropic marks stable across all of them is retrying refused batch requests on another model.